When an infrastructure-as-code pipeline provisions a federation rule, the binding between an issuer and a service account in Claude Platform's Workload Identity Federation (WIF), the Admin API expects the request to state workspace coverage. To switch the rule on in a single workspace from the start, the request passes that workspace's ID, such as `wrkspc_01JwQvzr7rXLA5AGx3HKfFUJ`, in `workspace_id`. Without that field, the request needs `applies_to_all_workspaces: true` instead. Further workspaces can be added afterward through the `/federation_rules/{rule_id}/workspaces` subresource.